Skeptics have a place in an AI rollout because their questions expose legitimate implementation concerns, according to Anthropic. Alongside them Anthropic wants enthusiastic early adopters, respected managers with influence over peers, and technical experts familiar with legacy systems as well as AI capabilities. People of these kinds, drawn from every level of the organization, should get extra training, a direct line to leadership, and recognition that raises their status and makes their advocacy visible. Anthropic's Enterprise AI Transformation Guide calls them change champions.